**A runaway build that Claude Code launched on my Linux machine stalled the whole session. Is there any way to cap that? While I'm asking, can I change how long fetched URLs are cached?**

Claude Code 2.1.233 added controls for each. On Linux, the `CLAUDE_CODE_TOOL_MEMORY_LIMIT` variable enables memory cgroup support for commands run through the Bash tool, so that a runaway build can't stall the session. It is opt-in, so you have to turn it on yourself.

For caching, that version introduced `CLAUDE_CODE_WEBFETCH_CACHE_TTL_MS`, an environment variable that sets the TTL (time to live) of the WebFetch tool's session URL cache. The default did not change and stayed at 15 minutes.